The Chrome DevTools plugin (chrome-devtools-mcp), which lets a coding agent control and inspect a live Chrome browser, can emulate mobile devices and custom viewports. Its Claude marketplace listing gives the purpose of this emulation as testing responsive designs. One of the listing's example prompts combines it with screen capture: "Take a screenshot of the homepage on a mobile viewport".